**Q: Docs first, tests later: that's how I've always worked. Same order for a Claude Agent Skill?**

Reverse it. Create evaluations before writing extensive documentation for an Agent Skill. Begin by running Claude on representative tasks without any Skill, and document the specific failures or missing context you see. Those are your gaps. Next, build three scenarios that test those gaps. If Claude left out pages while extracting text from a PDF, for instance, one scenario could check that every page is extracted. Working in this order ensures that the Skill solves real problems rather than documenting imagined ones, and it keeps you from anticipating requirements that might never materialize.